**Annotated template: the layout of `narrative.md`**

A hill-climb (`/claude-api hillclimb`) iterates on a Claude-powered app against a fixed eval, storing each round under `vN/`. Once a round is scored, `narrative.md` is written in this order:

```markdown
| round | change (one line) | test | train | s/turn | out toks | tool calls | $/run | spend |
|-------|-------------------|------|-------|--------|----------|------------|-------|-------|
| 0     | baseline          | ...  | ...   | ...    | ...      | ...        | ...   | ...   |

Best so far: round 1 (test 0.70). Next: combine round-1 rule with `effort=medium` and re-check latency.

<one short summary paragraph>
```

**The table.** It stays at the top and gains a row per round, starting from the baseline at round 0. After the round number and the one-line change come two quality scores, three performance measures (s/turn, out toks, tool calls) and two cost figures.

**The line under it.** The sample wording does two jobs. It names the leader with its test score, and it states the experiment to try next.

**The paragraph.** A model writes this anew every round from all `vN/change.md` rationales and all `vN/summary.json` results, covering every harness change so far and not just the latest. It says which variant is winning and why, for example: "v4 has the best recall, but v3's prompt tightening traded a little recall for precision and nets the higher overall score". The file is overwritten wholesale, so earlier paragraphs are not kept below it.

**The companion update.** Recording the round also touches `_state.json`. Its round number always advances, while `best` is replaced only if the new test score beats it.